**Undoing my auto mode customizations**

*I've fiddled with Claude Code's auto mode configuration so much that I no longer know what the original looked like. Is there a way to start clean, ideally one I can put in a script?*

There's a command for it. Claude Code 2.1.212, released July 17, 2026, added `claude auto-mode reset`, which restores the default auto-mode configuration. It shows a confirmation prompt first, and passing `--yes` skips that prompt:

```
claude auto-mode reset
claude auto-mode reset --yes
```

Use the first form at the keyboard, where you get a chance to confirm. The second suits a script, but it goes ahead without asking, so be sure you want the defaults back before you run it.